Whether a member with the "Custom" role in a Claude Enterprise organization can edit an administrative area, only read it, or not see it at all depends on the level chosen for that area in their custom role. Full read and write access, viewing included, is "Can manage." Read-only access is "Can view." Hiding the area from organization settings is "No access." There is no finer control, so a single page or setting inside an area cannot be allowed or blocked separately. The choice is made on the role editor's Permissions tab.